With either Enterprise Frontier Safeguards or Enterprise Data Controls, an organization obtains Access Transparency without filing a request. The feature, which records human views of covered content by Anthropic personnel in the Compliance API, turns on automatically for a workspace when the organization takes certain steps there. This applies on Claude Platform, Claude Platform on AWS and Claude Models on Google Cloud (Anthropic managed). Any workspace where the feature is not on gets no records.